**Memo to a new backend engineer: why our Claude API calls carry a `uprof_` ID**

You'll notice that most outbound Claude API requests in our support-bot service are tied to a user profile ID. Here is the background.

We sell the bot to other businesses, which puts us in the group that Claude Platform user profiles are meant for: anyone offering Claude in a product or service to people outside their company. Gateways, routers, and resellers are in the same group. Our internal jobs, like the nightly evaluation run, count as our own usage and need no profile.

Anthropic runs automated safety classifiers over API traffic. If we used no profiles, everything our customers send would show up as our organization's traffic, separated by a free-text `metadata.user_id` at best. One customer could then set off an enforcement action covering our entire organization.

Profiles narrow that. Say a furniture retailer and a travel agency both use the bot, and each one's requests carry its own profile ID. If the retailer's requests lead to a restriction or a ban, the action can apply to the retailer's user profile and not to the whole organization. When it lands on that profile, the travel agency's requests carry on unaffected.

Three rules cover your day-to-day work:

1. Call `POST /v1/user_profiles` once per end customer, not once per request.
2. Keep the `uprof_` ID that comes back, and send it on every request made for that customer.
3. Don't try to read customer details out of the ID. It is opaque and holds nothing of what we provided, so our own database maps IDs to customers.